Anthropic's DeepResearch Bench II cost figures are built from each attempt's usage records: the model's own tokens at list prices, averaged over three runs. The search and fetch tools hosted by the evaluation harness add no charges. Those tools worked over an Anthropic web index containing nothing dated after March 17, 2026, and the research agent had no shell. It made 12 to 33 searches per task, refused attempts counted, and about a quarter of its fetches returned an error.